**My manager wants our Claude prompt cache misses driven to zero. Reasonable goal?** *Read rates already look good. The leftover misses cluster in jobs we send through the Batch API.*

It isn't a useful target here. A prompt cache that already reads well needs no more work, so the time is better spent on another cost lever.

The leftover misses have an innocent explanation too. A cache breaker is something in the request that spoils reuse, such as dynamic content placed above the breakpoint. Misses among batch requests that are processed concurrently don't belong in that category, so they aren't evidence of a flaw in your prompt. With healthy reads and misses confined to concurrent batch work, leave the caching setup alone.